`allowedMcpServers` is the allowlist of MCP servers in Claude Code managed settings, the settings an organization deploys to its developers' machines. When the key is present but its value is invalid, Claude Code enforces it as an empty allowlist until the value is fixed, and no MCP server that a user adds is admitted. Servers the organization delivers through `managedMcpServers` still load, and `managed-mcp.json` servers load according to the rules for servers that skip the allowlist check. If just one entry is invalid, Claude Code strips it and enforces the valid subset.